A sports league's C# inventory tool maps each kind of Slack assistant setting to a fixed enumeration and throws an exception on anything else. A reviewer asks whether that will hold up over time.

It may not. The Claude Tag API, in beta for Claude Enterprise organizations, might add values at any time to the `type` field of these objects:

* a guest policy
* a reply mode
* a setting's source
* a Bundle target
* a credential's authentication
* a domain entry's action

With a closed enumeration, one new value would stop the whole inventory run. The tool should accept an unrecognized `type` as a plain string instead of failing on it. In practice, it keeps its special handling for the values that it knows, and a default branch stores or displays the raw string and moves on to the next record.